**Q: My understanding is that Linux beats Windows or Mac for running a Zoom Video SDK bot with no display. True? Any catches?**

A: True, going by the video-sdk/linux skill in the partner-built Zoom plugin for Claude (anthropics/knowledge-work-plugins). It rates headless support as excellent on Linux, citing Docker, and as limited on Windows/Mac. The skill attaches two Linux requirements. PulseAudio is required for audio, whereas audio on Windows/Mac is native. Virtual devices are required for headless use on Linux, whereas on Windows/Mac they are optional. The skill explains that Docker and other headless environments have no audio devices, and its solution is a virtual audio speaker and a virtual mic.